Too little effort, meaning an effort setting below what the task demands, shows up in Claude Chat and Cowork in two ways. Instructions get missed, or long work wraps up before it is finished. The fix is to turn effort up, ask again and watch whether the new answer follows the instructions.